A board adviser is summarizing how senior leaders at data companies explain their AI alliances, and she wants one executive's reasoning in his own words.

Christian Kleinerman, EVP of Product at Snowflake, gives it in Anthropic's Snowflake case study. He said the partnership with Anthropic "represents a massive leap forward in expanding on our promise to provide thousands of global customers with easy, efficient, and trusted AI for a holistic set of enterprise use cases." His explanation turns on location: the models go to the data. In his words, "By bringing Anthropic's industry-leading models to customers' enterprise data where it already lives, within the security and governance boundaries of the AI Data Cloud, we will unleash new ways for businesses to harness this data." The last clause is a forward-looking statement by Kleinerman.